Before each follow-up question, a legal research chat rebuilt the previous answer by hand, keeping only the last paragraph whenever a second model had taken over. Its developer wanted to know how much of that cleanup was necessary.

The chat uses server-side fallback, a beta (`server-side-fallback-2026-07-01`) on the Claude API and Claude Models on Google Cloud (Anthropic managed) that retries refused requests on another model. A `fallback` block in `content` marks each handover. When the assistant turn goes back, three things stay: each `fallback` block in the position where it appeared, every block after the last `fallback` block, and all `text` blocks, including the first model's.

Edits matter only after a refusal partway through a stream, because then blocks come before the last `fallback` block. Non-streaming responses put the `fallback` blocks first. Requests that enable Resumable Messages follow different rules for which blocks stay in `content`.